**Detecting when Claude Code managed settings override app policy**

On a given computer, the policy of Claude Desktop can be overridden by other Claude Code managed settings present there. Administrators of third-party (3P) deployments gained ways to see this on 2026-11-10: an event sent to their OTLP collector, a notice in local Code sessions, and an entry in the diagnostic report that includes the fix. All three signals belong to one warning, which v5.1231.0 introduced.